# Zoom RTMS: the signaling side and the media side compared

A Zoom RTMS client talks to two kinds of server over WebSockets. The RTMS connection reference in the Zoom Plugin, a partner-built Claude plugin in Anthropic's knowledge-work-plugins repository, assigns them different traffic and different time limits.

| | Signaling | Media |
|---|---|---|
| Time limit | 60 seconds to reconnect | 65 seconds of keep-alive tolerance before timeout |
| Sample message sent by the client | EVENT_SUBSCRIPTION (msg_type 5), `VIDEO_SUBSCRIPTION_REQ` (msg_type 28) | Transcript media handshake (msg_type 3) |

**Control messages.** In the plugin's sample code, the signaling socket carries the event subscription, where event_type 8 stands for `PARTICIPANT_VIDEO_ON` and event_type 9 for `PARTICIPANT_VIDEO_OFF`. It also carries the request for one participant's video, with the fields `user_id`, `subscribe: true` and `timestamp`. These numbers come with a caution: the March 2026 changelog did not publish numeric values for the new message types, so the reference says to consult the protocol definitions before hard-coding them.

**Media messages.** Incoming data is labelled by kind, with audio as msg_type 14, video 15, screen share 16, transcript 17 and chat 18. Transcript therefore has two numbers that are easy to confuse: it is requested with `media_type: 8` in the handshake and delivered as msg_type 17. That handshake also controls Language Identification (LID) through `media_params.transcript`, where the sample sets `content_type: 5` (TEXT), `src_language: 9` (English) and `enable_lid: false` to hold the transcript on `src_language` rather than auto-switch.

**What the two share.** RTMS never reconnects on its own, so the application supplies the retries. The reference's example schedules a reconnect on the WebSocket `close` event and doubles the wait each time with `retryDelay = Math.min(retryDelay * 2, 30000);`, which caps it at 30,000 ms.